**Q: We're looking at the AWS Marketplace plugin for Claude, and I was wondering whether it does anything with files. Which of its tools deal with uploads?**

Three of the 11 tools on the AWS Marketplace plugin's Claude marketplace listing concern files:

- `generate_aws_marketplace_file_upload_url`
- `get_aws_marketplace_uploaded_files`
- `delete_aws_marketplace_uploaded_file`

Going by the names, the first generates a URL for uploading a file, the second gets the uploaded files, and the third deletes an uploaded file. The get tool's name ends in the plural `files`, and the delete tool's name ends in the singular `file`.